"HTTP error (status 401)", "HTTP error (status 403)", and "HTTP error (status 404)" each point to a setting on a Claude API OpenTelemetry destination, the configuration that tells the API where to send spans and how to authenticate. For 401 and 403, the likely culprit is an incorrect authentication header. For 404, suspect the path in either the **OTLP endpoint URL** or the **Traces endpoint URL**.